When you want to settle on an approach with Claude before any code is changed, the Claude Code extension for VS Code offers two routes. One is to click the mode name at the bottom of the prompt box, set the permission mode to **Plan**, and send your task. The shorter route combines both actions: put `/plan` in front of the task in the prompt box, as here:

```text
/plan fix the auth bug
```